**Picking an eligible workspace for a Linked billing app**

Two conditions decide whether a workspace can serve as an OAuth app's default workspace in Claude Platform's Linked billing beta: it must be unarchived, and it must include the app's operator service account as a member. All service accounts belong to the organization's built-in **Default** workspace, so that choice always works. If you can't find where to choose, save an operator service account first. The control then shows up beneath it on the **Client authentication** tab, labeled **Default workspace for platform auth mode OAuth tokens**.